Tomás builds scheduling software for veterinary clinics, and his everyday shell exports several variables for local experiments and for the office proxy. He now needs to bring a Docker Compose stack back up while fixing the session review on his self-hosted Managed Agents server.

That review is risk detection, and troubleshooting it can involve `docker compose up`. Two rules apply to the command. First, run it only in a terminal with no `ANTHROPIC_`, `CMA_`, `SSL_CERT_`, or proxy variables set. Tomás can list any offenders and switch to a clean terminal if something prints:

```bash
env | grep -iE '^(ANTHROPIC_|CMA_|SSL_CERT_)|proxy'
```

Second, use the same `COMPOSE_FILE` value or `-f` options that started the stack. If it was started with two `-f` options, he passes those same two again.